**`/mcp enable <name>`**

`/mcp enable <name>` is the Claude Code command that users were directed to when version 2.1.6 removed an older shortcut. Until that release, an MCP server could be enabled or disabled by @-mentioning it. Version 2.1.6 took that ability away and named this command as the one to use instead.

```text
/mcp enable <name>
```